An organization's design system for Claude Design, the setup that keeps generated designs consistent with the brand, is best built by designers from two disciplines. Anthropic recommends involving both brand designers and product designers. Working together, they can make sure the design system covers brand identity as well as product UI patterns.